`CLAUDE_CODE_DISABLE_EXPERIMENTAL_BETAS=1` makes Claude Code suppress most pre-release fields in its requests. It addresses `400` errors from an LLM gateway that name `context_management`, `Extra inputs are not permitted` or other unrecognized fields, which occur when the gateway forwards to an upstream that rejects fields Claude Code sends to Anthropic-format endpoints.

```bash
export CLAUDE_CODE_DISABLE_EXPERIMENTAL_BETAS=1
```

The flag doesn't gate every beta. For the remaining ones, set the matching `CLAUDE_CODE_USE_*` provider variable, so that Claude Code sends only what that provider accepts.